When a cross-organization read in the Claude Enterprise Plugins API fails, the status code helps separate a formatting mistake from an access problem. A value that is neither a UUID nor an `org_` ID draws a `400`, and the fix is to copy the organization UUID from claude.ai's settings or use its `org_`-prefixed form. A `404` can signal that the organization lies outside the key's parent or that the API is unavailable to it. Both outcomes concern the value sent in `organization_id`.